**Suppose `bedrock-mantle` doesn't list Claude Opus 5.6. What's my fallback, and what could I lose by taking it?**

First confirm it by reading the supported models for `bedrock-mantle` on Amazon Bedrock. If Claude Opus 5.6 is absent, call `bedrock-runtime` instead. That endpoint covers the `InvokeModel` and `Converse` APIs and takes this ID:

```text
global.anthropic.claude-opus-5-6
```

Before you change endpoints, list the features your code relies on, such as token counting, and check that each one is supported where you're going. Note too that the `global` prefix in this ID lets AWS route your requests worldwide.